**A crossword builder's hint parser goes quiet**

A crossword-construction tool let Claude consult a second model through a server tool on the Messages API. After the move to long-running agent sessions, the parser that extracted the guidance finds nothing, and the old tuning options have no obvious home.

The advisor exists on both surfaces, but Claude Managed Agents (beta) configures and delivers it differently. Its `advisor` setting holds just `type` and `model`:

```json
{ "type": "enabled", "model": "claude-opus-5-6" }
```

There are no `max_uses`, `max_tokens` or `caching` fields. Advice arrives through thread events, specifically `agent.thread_message_received`, so the parser should stop looking for `advisor_tool_result` blocks.

Two things transfer. The model compatibility table still decides valid pairings, and the split between plaintext and redacted results still follows the advisor model. A redacting advisor such as `claude-opus-5-6` shows clients only a placeholder. Amazon Bedrock has no advisor models for Managed Agents.